**Complete `main.rs` for calling Claude through Amazon Bedrock**

*New to async Rust. Could someone show the whole program, imports included?*

This program uses the Anthropic Rust SDK against Bedrock's `bedrock-runtime` endpoint, with Claude Opus 4.6 on global routing:

```rust
use anthropic::{
    platforms::bedrock,
    types::messages::{MessageCreateParams, MessageParam},
};

#[tokio::main]
async fn main() -> anthropic::Result<()> {
    let client = bedrock::ClientBuilder::from_env()
        .region("us-west-2")
        .default_header("anthropic-version", "bedrock-2023-05-31")
        .build()?;

    let model = "global.anthropic.claude-opus-4-6-v1";
    let params = MessageCreateParams::builder()
        .model(model)
        .max_tokens(256)
        .messages([MessageParam::user("Hello, world")])
        .build();
    let message = client.messages().create(params).await?;
    Ok(())
}
```

`#[tokio::main]` lets `main` be async, and returning `anthropic::Result<()>` lets you use `?`. The client's `.build()` takes a `?`, while the params builder's `.build()` doesn't. The `default_header` line is required for models numbered 4.6 or lower, which includes this one.